**The `CallToolRequestSchema` handler in a Claude Code channel**

The `CallToolRequestSchema` handler runs when Claude invokes a tool on a channel server, an MCP server that pushes events into Claude Code (research preview). This TypeScript version checks that the tool name is `reply`, reads `chat_id` and `text` from `req.params.arguments`, sends the message and returns `sent` as text content. Any other tool name raises an error. `mcp` is the `Server` instance, and `send()` is the developer's own outbound function, such as a POST to the chat platform.

```ts
mcp.setRequestHandler(CallToolRequestSchema, async req => {
  if (req.params.name === 'reply') {
    const { chat_id, text } = req.params.arguments as { chat_id: string; text: string }
    send(`Reply to ${chat_id}: ${text}`)
    return { content: [{ type: 'text', text: 'sent' }] }
  }
  throw new Error(`unknown tool: ${req.params.name}`)
})
```